The actual numbers behind an organization's Messages API rate limits arrive as pairs: a limiter name in a string field `type` and the configured limit in a numeric field `value`. Names include `input_tokens_per_minute_cache_aware` and `requests_per_minute`. Each pair is a `BetaOrganizationRateLimitValue` object, and the Claude API's beta endpoint `GET /v1/organizations/rate_limits` collects them in the `limits` array of every entry. The zero below is only a placeholder.

```json
"limits": [
  {
    "type": "input_tokens_per_minute_cache_aware",
    "value": 0
  }
]
```